Removing an invoice, invoice item, note, note link, project budget or task corresponds to one of six tools: `destroy_invoice`, `destroy_invoice_item`, `destroy_note`, `destroy_note_link`, `destroy_project_budget` and `destroy_task`. Reading a company, doc, note or task corresponds to `get_company`, `get_doc`, `get_note` and `get_task`, and board groups are listed with `list_board_groups`. These eleven deletion and read tools are part of the tool list that the Bonsai plugin shows in the Claude marketplace.